**I rely on `citations` and `cache_control` on my Messages API web tools. What are they called on the agent toolset?**

They have no counterpart there. The agent toolset in Claude Managed Agents (beta) does not offer `citations`, `cache_control`, or `max_uses` (`cacheControl` and `maxUses` in the Java and PHP SDKs), so remove all three when you move a `web_search` or `web_fetch` configuration over from the Messages API server tools.

The domain filters keep their names. `allowed_domains` and `blocked_domains` go on the `web_search` and `web_fetch` entries in the toolset's `configs`. Check their contents as you move them, because Managed Agents caps each list at 64 domains, accepts ASCII domains only, and doesn't allow a path on a `web_fetch` domain.